An online bookstore already operates a search and page-retrieval service of its own, and its engineers want the lookups of their recommendation agent to stay in their hands. The agent runs on a self-hosted Claude Managed Agents server and needs to read reviews on the web.

The built-in `web_search` and `web_fetch` tools don't fit that goal. The inference provider runs them, so queries and URLs can carry session text to the provider's search service and to the sites read. A domain list doesn't change this for searches, because each query still goes to the search service.

When search queries and URLs must stay under the operator's control, the route is to give agents web access through the operator's own MCP server instead. The bookstore exposes its service that way and leaves the built-in web tools off, which is their default on a self-hosted server.